**Code with Claude Tokyo: the day in order**

Anthropic's Code with Claude event in Tokyo had a one-day agenda with three parallel tracks: a main stage, a breakout stage and workshops. Many sessions were marked as presented in Japanese. This timeline follows the fixed points of the day and the talks by Japanese companies, all six of which were listed in Japanese.

- **08:00–09:00:** Check-in and breakfast opened the program.
- **09:00–10:00:** The opening keynote was scheduled on the main stage, with four Anthropic speakers: Angela Jiang, Cat Wu, Dianne Penn and Katelyn Lesse.
- **12:00–12:30:** Kohei Noguchi of CyberAgent / MG-DX had the breakout stage for a talk on moving from "AI-assisted" to "AI-delegated" development.
- **12:30–14:00:** Lunch was set for this slot.
- **13:50–14:20:** Yusuke Kaji of Rakuten Group was listed on the main stage with "Rakuten's AI-nization: Autonomy × empowerment".
- **14:35–15:05:** Kentaro Someya and Tatsuto Fujii of Mizuho Financial Group followed on the main stage, on building an AI-native engineering organization.
- **15:20–15:50:** Ryu Yokoji of freee was scheduled on the breakout stage with "Rebuilding SaaS for AI: Where the done-for-you experience finally began".
- **16:05–16:35:** Yuki Kitamura of Nomura Research Institute had a main stage slot on picking models with business-task benchmarks in a continuous eval (evaluation) loop.
- **16:50–17:20:** Yu Nakai of Mercari was listed on the breakout stage, on moving toward human-on-the-loop, AI-native software development.
- **18:00–20:00:** An evening reception closed the agenda.